Two drafts of a recipe-writing skill sit on a food blogger's laptop. She likes the newer one, but she suspects that she prefers its results only because she knows it is newer. She wants two results judged side by side without the judge knowing which is which.

Anthropic's skill-creator skill, from the `anthropics/claude-plugins-official` GitHub repository, has a file for this: `agents/comparator.md`. It describes how to do a blind A/B comparison between two outputs. It lives in the `agents/` directory, which contains instructions for specialized subagents, and SKILL.md tells Claude to read it when it needs to spawn the comparing subagent.

Where she works matters. The skill says that blind comparison requires subagents. Claude.ai doesn't have them, so the skill's instruction there is to skip blind comparison. Cowork does have subagents.